**A large tool catalog and a cache worth keeping**

An assistant may have many tools available yet need only a few in any one conversation. Rewriting the tool definitions between requests is costly under Claude API prompt caching, because modifying them invalidates the tools, system and messages caches together. What the application needs is on-demand loading that leaves the cached prefix alone. The tool search tool provides it: tools deferred with `defer_loading` stay out of the prefix and are brought in only when discovered.